**Q: I can choose a scope when I add a plugin marketplace in Claude Code. Can I also say which scope to remove it from?**

Yes. Claude Code 2.1.152, released May 27, 2026, made `claude plugin marketplace remove` accept a `--scope` flag. It takes one of three values:

- `--scope user`
- `--scope project`
- `--scope local`

The flag was added for symmetry with the commands that already took a scope: `marketplace add`, `install` and `uninstall`. To target the project scope, for example, append `--scope project` to your `claude plugin marketplace remove` command. Check `claude --version` if the flag isn't recognized.